**How to Start Using the Motley AI Plugin with Claude**

Motley AI is a Claude marketplace plugin that places a semantic layer, a set of shared metric definitions, dimensions and table relationships, over a business database. The steps below put its listed capabilities in a workable order.

1. **Get a Motley account.** The plugin cannot be used without one.

2. **Choose the data.** There are two options: connect your own database, or try Motley with demo data.

3. **Check your role before changing definitions.** Editing semantic definitions requires the editor role, so the person doing the next step needs it in order to change definitions.

4. **Set up and curate the layer.** This work has three parts. Describe the tables, define metrics such as revenue or active customers, and then verify those definitions against real questions.

5. **Save business context.** Motley lets you record this context once, and later analyses then reuse the same definitions.

6. **Ask questions.** The plugin supports questions about KPIs (key performance indicators), trends, comparisons, rankings and breakdowns. The answers are computed from your governed definitions, meaning the shared ones held in the semantic layer.

As an illustration of steps 4 and 6 together, an editor might define "active customers" and test the definition on a question the business really asks. A colleague who later requests the trend in active customers gets a figure computed from that governed definition.